**One Slack channel keeps getting "Couldn't check this channel just now"**

A retry normally clears this Claude Tag message, so repetition in a single channel suggests another cause: the Slack membership check may be failing because the channel is unusually large. One way around it is to have Claude stop running the guest check, which usually ends the message. That choice has a cost, since the check is dropped for all channels in the scope, and an admin should first consider what gets exposed. The change is made on the channel's page by setting **How should Claude work in channels with guests** to **Full access**.